**After I push a new agent version with `ant apply` for the Sentry autofix quickstart, I should recheck the Sentry tool settings in the Console, right?**

Right. The README for the Sentry autofix quickstart, a Claude Managed Agents app that turns Sentry errors into pull requests, asks for this check after `ant apply` publishes a new agent version. In the Managed Agents Console, verify two things: the five Sentry MCP tools are still enabled with **always allow**, and the remaining Sentry tools are still disabled.

Both halves matter. A permission that has drifted to `always_ask` parks the unattended session and no pull request opens. The enabled tools are the ones that read, plus Seer (Sentry's root cause analysis), which keeps the agent from resolving or reassigning issues itself.